**Where do administrators sign in to Claude for Government?**

*I assumed the admin controls were somewhere inside Claude Desktop, but I can't find them. What am I missing?*

Administration happens in the Claude for Government web portal, which you open in a browser. The portal is separate from Claude Desktop and the other Claude apps, which are where members use Claude. To get in:

1. Open your agency's Claude for Government address followed by `/gateway`.
2. Enter your work email.
3. Select **Continue**, which opens your agency's usual sign-in page.
4. After you sign in, acknowledge the system-use notification.